**The `audience` annotation in MCP**

`audience` is an optional annotation, meaning a hint to clients about how to use or display a resource, in the Model Context Protocol (MCP), specification version 2026-07-28. Its value is an array that names the intended audience or audiences of the resource. The valid values are `"user"` and `"assistant"`. Listing the two together marks content as useful for both:

```json
{
  "annotations": {
    "audience": ["user", "assistant"]
  }
}
```

Clients can filter resources on the basis of this array.